`group_by=["actor"]` makes the cost endpoint of the Usage and Cost Analytics API report spend per actor. Combined with `actor_types=["user_actor"]` and a `starting_at` on the first day of the month, it yields month-to-date spend for the members of a Claude Enterprise organization, one row for each member. Rows are ordered with the highest spend first by default.

```python
client = anthropic.Anthropic()

cost_rows = client.beta.organization.analytics.cost.list(
    starting_at="2026-06-01T00:00:00Z",
    actor_types=["user_actor"],
    group_by=["actor"],
    limit=1000,
)
```

This Python SDK call needs an Admin API key with the `read:analytics` scope.